A contractor named Wei wants only the failing security checks for a client's Claude organization. He appends `?rating=failed` to his request and gets a 400 back.

The Compliance API's security posture endpoint, `GET /v1/compliance/organizations/{organization_id}/security_posture`, takes no query parameters. It has no filter, and a request with any query parameter returns 400. Wei should request the full list and filter the parsed response in his own code, here in Python:

```python
failed = [c for c in posture["controls"] if c["rating"] == "failed"]
```

Two other causes produce a 400. The `anthropic-version` header is required, so omitting it or sending a value that is not an available version is rejected. The request is also rejected when the Compliance API is not enabled for the API key's parent organization. The `x-api-key` header is listed as optional.